**How to Upgrade a Folder of Loose Scripts to `anthropic` 1.x (Python)**

Some code that calls the Claude API lives in a plain directory of `.py` files, with no `pyproject.toml`, no requirements file and nothing else that declares the `anthropic` package. These steps take such a folder from SDK 0.x to 1.x.

**1. Find out what the scripts run against today.** With no declared requirement to read, the environment is the only evidence. This command prints the installed SDK version:

```bash
python -c "import anthropic; print(anthropic.__version__)"
```

**2. Check the interpreter.** SDK 1.x needs Python 3.10 or later, so a machine still on 3.9 has to move up first.

```bash
python --version
```

**3. Confirm that 1.x is published.** PyPI's JSON endpoint lists the versions without involving pip:

```bash
curl -s https://pypi.org/pypi/anthropic/json
```

In the response, look at the `releases` object. Each of its keys is a version. Note the newest one in the 1.x line. If there is none, stop here, because a 1.x requirement could not be installed.

**4. Update the code.** Fix the places where the scripts use the SDK.

**5. Hand over an install command, not a new file.** The upgrade does not call for inventing a manifest. Put the command in your report, substituting the version from step 3:

```bash
pip install "anthropic==<newest 1.x version>"
```

Step 5 applies equally when `anthropic` reaches a project transitively, meaning another package pulls it in and no manifest in scope names it.